**No question in the request for help**

To let a quick model ask for guidance, the author of a music-library tagging agent planned a prompt rule: after every tenth file, write a summary and pass it to the smarter model. With the Claude advisor tool (beta, header `advisor-tool-2026-03-01`), neither the schedule nor the summary is needed.

Once the `advisor_20260301` tool is in the Messages API `tools` array, the executor, meaning the faster model doing the task, determines when to call it, just as it does with any other tool. The call shows up as a `server_tool_use` block with `name: "advisor"`, and its `input` is empty. That emptiness is by design. The executor only signals that the moment has come, and the server supplies the context to the advisor, the higher-intelligence model, by handing it the executor's transcript.